`claude plugin list` in Claude Code shows a session-only plugin, meaning one loaded by `--plugin-dir` or `--plugin-url`, only if the same flag comes before the subcommand:

```bash
claude --plugin-dir ./my-plugin plugin list
```

The plugin is then listed as `<name>@inline` beneath a heading that starts with `Session-only plugins`. With `--json`, its `scope` is reported as `session`.